**Post-incident review (illustrative): shifted highlights on scanned pages in an OCR batch using Claude**

**What happened.** A batch job sent A4 pages scanned at 130 DPI to a Claude model on the standard resolution tier and drew the returned bounding boxes on the original files. The boxes landed above and to the left of the text, and the gap widened toward the bottom-right of each page.

**The mistaken assumption.** Each scan measured 1075×1520 pixels. Since both sides were shorter than the tier's 1,568 px maximum, the team concluded that no resize would occur.

**Actual cause.** Claude also enforces a budget of visual tokens, and exceeding it shrinks an image whose sides are within bounds. Missing this is the most common source of misaligned coordinates. The scan costs 39 × 55 = 2,145 tokens against a standard-tier budget of 1,568, so Claude worked on a 924×1307 version and reported positions in that smaller image. A corner returned as `(462, 650)` corresponded to roughly `(538, 756)` on the original.

**Why the prototype looked correct.** It had run on a high-resolution-tier model. That tier's budget of 4,784 tokens holds the 2,145-token scan, so nothing was resized and the coordinates fit the 1075×1520 file as returned.

**Corrective actions.**

1. Resize scans to 924×1307 before sending them to the standard-tier model and draw boxes on that copy, or rescale the returned values to the original size.
2. Spell out the expected coordinate format in every prompt, because accuracy is best when it is stated.
3. Overlay boxes on sample pages and inspect them by eye before any large run. Claude's spatial reasoning has limits even when the arithmetic is right.